**The MCP server I depend on changes its tools now and then. How do I hold the list steady across turns of one Claude API conversation?**

Send back the `mcp_tool_listing` block. On September 22, 2026, in beta on the Claude API, responses began recording the tool list fetched from each MCP server in a block of that type. Returning the block in a later request pins that list. Two beta headers are involved: `inline-tools-2026-09-15`, which lets you define tools inside a mid-conversation system message, and the MCP connector's `mcp-client-2026-09-15`. With both set, the definition in a `tool_addition` block can also be an MCP toolset.